**Q: Annotation processors and third-party libraries: covered by Claude Code's Java LSP plugin?**

Both are covered. According to its Claude marketplace listing, the Java LSP (Eclipse JDT.LS) plugin includes annotation processing support, so Java projects that rely on processing annotations are within its scope. It also includes automatic source resolution for external libraries, which means that the source for a library outside your own code is resolved automatically. The plugin provides these features by integrating the Eclipse JDT Language Server (JDT.LS) with Claude Code, and it supports Maven, Gradle, and standalone Java project configurations.